**Q: Agent, environment, session: these sound like three names for one thing. How does Claude Managed Agents separate them?**

Each covers a different question. The **agent** holds the model, the system prompt, the tools, the MCP servers and the skills. The **environment** is configuration for where sessions run. The **session** joins them: it's a running instance of the agent inside an environment, working on a specific task and generating outputs.

Take a coding assistant as an example. Choosing `claude-opus-5-6` and writing the system prompt is agent work. Deciding between Anthropic's cloud sandbox and your own infrastructure is environment work. The run that actually performs a coding task is the session. Managed Agents is in beta.